Two records about the same telemetry destination could show URLs of different lengths in the Claude Compliance API Activity Feed. The dividing line was a change on December 16, 2026. Records from before it preserved the destination URL in full, whereas later ones carried just the scheme, the host, and a port if there was one, as in `https://collector.example.com`. The activities concerned were `platform_telemetry_destination_created` and `platform_telemetry_destination_updated`.